**A runbook for a suspect sandbox**

An online retailer's catalog-cleanup agent runs on self-hosted Claude Managed Agents. The team's incident note has a single line, "kill the container", and a reviewer asks whether that is enough.

It covers only one of three steps. After pausing the session's own agent, an administrator does the following:

1. Stop the sandbox, using the session's ID in the command.
2. Force-stop the session's work item, which is its entry in the environment's queue. This ends the worker's token for the session.
3. Revoke and replace each credential that the sandbox could read.

The note should also say what to do when the stop command matches nothing: recheck the session ID, and confirm that the terminal points at the right Docker host or Kubernetes namespace. On Kubernetes, the team also stops any pod of the session that shows `Terminating`, since its code can still be running.